Claude Code 2.1.341 was the version bundled with Claude Desktop v18.57950.2, released on 2026-12-09, and that release also required it on SSH hosts used for Code sessions. The SSH helper did not change and stayed at b64ef881a84fdc08c3d2de36e2d39269e388a0bd. Administrators who install Claude Code on their SSH hosts themselves, or serve it from their own mirror, had to add 2.1.341 before computers updated. Otherwise, sessions on those hosts might not start.